**Deletion of an `academy_enrollment`**

An `academy_enrollment`, the Admin API's record of one member's enrollment in one Claude Academy course, is deleted when the member takes either of two actions: deleting their Claude Academy data or deleting their Claude account. Either is sufficient alone. Deletion differs from withdrawing from a course, which has a status of its own, `withdrawn`, in the enrollment's `status.type` field.